**How many rounds will a Claude Managed Agents outcome run if I don't set a limit? I'd like to allow 50.**

Fifty is out of range. An outcome in Managed Agents (beta) is a loop in which the agent iterates, a grader scores the artifact against your rubric, and the agent revises. The cap on that loop is `max_iterations`, an optional integer on the `user.define_outcome` event. Leave it out and the default is 3; the maximum is 20. A value such as `"max_iterations": 5` sits in the event beside `description` and `rubric`. The loop can finish before the cap if the artifact meets the rubric or the work is interrupted.